An automation at a recipe-publishing platform changes a customer's plan as soon as the customer clicks "I've finished in the portal." Anthropic told this platform that its end customers apply for zero data retention (ZDR) from the enrollment link, which opens Anthropic's Verification Portal. A developer is about to make the same button grant ZDR.

The click is the wrong trigger. It shows only that the customer says they are done. Linking a user profile, the record that identifies an end customer's Claude traffic, approves nothing by itself, and Anthropic doesn't notify the platform when it happens.

Before giving ZDR to an end customer who applied for it, the platform checks that the customer's data retention exemption is `active`. ZDR has its own conditions and its own status field, so the automation should wait on that status and grant ZDR only when it reads `active`.